A 400 on a request that forces a tool call through `tool_choice` is expected after an upgrade from Claude Opus 5 to its successor on the Claude API. Three other breaks arrive with it. Computer use has to move to `computer_toolset_20260801`. Thinking blocks are bound to both the model and the conversation. Switching thinking off is impossible, which leaves effort, `medium` by default, as the sole control. These four changes belong to Claude Opus 5.5.